A helper method in the SDK that Priya uses for her Model Context Protocol (MCP) server is being phased out. She wants to tell the SDK's maintainers that the protocol's retirement rules protect it.

Those rules come from SEP-2596, the MCP feature lifecycle and deprecation policy created on 2026-04-17, and they do not reach her case. The policy governs features of the MCP core specification: protocol messages, capabilities, transports, schema types, and normative behavioral requirements. Three things lie outside it: the independent lifecycle of SDK-specific APIs, registry policies, and the revision lifecycle of the specification document (Draft, Current, Final), which the MCP versioning guide defines.

Priya should first determine what is being retired. A transport or a protocol message falls under SEP-2596, while a method specific to her SDK has its own lifecycle. Since SEP-2596 is preserved as a historical record, the current MCP specification holds the authoritative requirements.